`srt-proxy`, the standalone HTTP proxy in Anthropic's Sandbox Runtime (srt), contains no policy of its own. Every request that it would forward is first put to the decider, a separate process run by the same embedding host that launches the proxy. A request goes out only when the decider allows it, so the decision to forward traffic is made in the host's decider and not in the proxy.